If an agent must always read memory files exactly as the store provides them, close each route by which the sandbox's local copy could be edited. On a self-hosted Claude Managed Agents worker (beta), the `write` and `edit` tools already refuse to write under the directory of a store with `read_only` access. What remains open is configured per agent: withhold any custom tool or MCP server that writes to the sandbox's filesystem, and turn off the `bash` tool.